A bakery owner loves baking and dreads the behind-the-counter chores that fill her evenings. She has heard that the company behind her payment system uses AI heavily for its own engineering, and she asks whether any of it is meant to reach shops like hers.

Bradley Axen, Head of AI Capabilities at Block, addressed this in an Anthropic interview dated October 8, 2026. He said the next phase is bringing these technologies to customers through Block's products, which include Square for sellers and Cash App for consumers. His examples were helping a small business handle back-of-house operations it doesn't want to spend time on, and helping a Cash App customer manage their finances. He called Claude a new lever that can change what people expect software to do, and he offered a prediction: "Increasingly, I think our products will be built on demand with AI to solve specific problems."